Tomás, a wedding photographer, reads a blog post listing the "average" price of a lead in his industry. He pays more than that and worries that his ads are failing.

The ad-manager skill in Anthropic's Small Business plugin uses a different yardstick. Its diagnostics reference sets campaign status cutoffs relative to the account's own trailing 90-day average, meaning the account's average over the most recent 90 days, and not relative to an industry benchmark. The stated reason is that "Benchmarks from the internet do not know this owner's market."

The reference's worked example shows the method. Okonkwo Mechanical spent USD 3,100 over 30 days for 41 leads at USD 76 each. Its trailing 90-day average was USD 58, so the account was 31% worse than usual and rated Watch. Tomás would make the same comparison, setting his current cost per lead against his own 90-day figure.